# Troubleshooting /tags in Claude and Claude Code

The `/tags` command attaches a spend-tracking tag, such as a cost code, to a chat or session in an eligible Claude Enterprise organization.

**`/tags` is missing in Claude Code.** The terminal and VS Code need version 2.1.345 or later. Restart Claude Code, or run Developer: Reload Window in VS Code. Both `/tags` and `/project` depend on feature-flag fetching, so neither appears when telemetry is turned off.

**Tags disappeared.** In the terminal, a conversation's tags return when you resume it on the same computer with Claude Code 2.1.346 or later. Earlier versions and new conversations need `/tags` run again, and so does VS Code after a window reload.

**A running Cowork task needs a tag.** Typing `/tags` works in chats and new Cowork tasks. For a task already running, use the menu on the task's name.

**Work was counted under the wrong tag.** A tag applies from your next message. If Claude is still working when you change a tag, the rest of that work may count under the new one, so wait until it finishes.

**A sixth tag can't be added.** A chat holds up to five tags, each with one value.

**Tags don't work here at all.** Chats in a project and Claude Code with a project set use the project's tags. Chat and session tags also don't work in incognito chats, Claude Mobile, Remote Control, self-hosted runners, Cowork scheduled tasks in the cloud, Claude for Office, Claude in Chrome, Claude Design, Claude in Slack and Microsoft Teams, Claude Meetings, Artifacts, voice mode, the Claude API or Console, or Claude Code through Amazon Bedrock, Vertex AI, a gateway, or an API key.